`external_storage_in_use` is an HTTP 400 error from the beta External Storage endpoints of the Claude API, which manage buckets that an organization registers from its own cloud account. It means the storage is `active` or `draining`, so the delete request did not erase it. The error message says what to do next. For `draining` storage, the refused delete may still have started a removal that can't be undone, so the caller should get the storage and read `status.removal_started`.

```
DELETE /v1/organizations/external_storage/{external_storage_id}
GET    /v1/organizations/external_storage/{external_storage_id}
```